The Limble CMMS vendor MCP server, at `https://mcp.limblecmms.com/mcp`, can be added through the Claude for Manufacturing plugin's `custom-connector` skill. Per `known-systems.md`, a Limble Super User generates an API key at Settings → Configuration → API Keys, and the secret is shown once. The client ID and secret are sent as the `Limble-Client-ID` and `Limble-Client-Secret` headers, set as `LIMBLE_CLIENT_ID` and `LIMBLE_CLIENT_SECRET` in the environment the connector runs in. Write scope is unconfirmed, and the credentials never enter the conversation.